**Does the image token cost of a PDF page change between Claude models?**

*I've worked with the API for a while and expected newer models to spend more visual tokens on each PDF page. Should I budget a different ceiling per model?*

One ceiling covers them all. The Claude API converts each PDF page into an image, and that image uses at most 1,568 visual tokens on every model. The cap is uniform because the API fits page images within the limits of the Standard resolution tier. A 10-page PDF, for example, uses no more than 15,680 visual tokens for its page images. Text tokens are counted in addition, typically 1,500–3,000 per page depending on content density.